A primary accent and a secondary warm accent are the first two roles listed in the palette of a sunset-inspired theme from Anthropic's theme-factory skill. The primary role goes to `#e76f51`, named Burnt Orange, and the secondary role goes to `#f4a261`, named Coral. The theme with this pair of accents is Sunset Boulevard, found in the anthropics/skills GitHub repository.